The reporting service at a bike-share company pulls from a dozen vendors through one shared HTTP helper, and its maintainer doesn't want to add another library just to fetch Claude spending. She needs to know what each hand-built request has to carry.

The Usage and Cost Analytics API is in beta, so every request needs two headers in addition to the credential. One is an `anthropic-version` header. The other is the beta header, with this exact value:

```text
anthropic-beta: analytics-usage-cost-2026-08-24
```

The rule holds for `GET /v1/organizations/analytics/usage` and for `GET /v1/organizations/analytics/cost`, on every call rather than only the first. Setting both headers as defaults in her helper's Claude configuration covers it.

Had she chosen the SDK or the `ant` CLI, there would be nothing to set, because both tools send the two headers automatically.